Automatic deletion of an idle chat in Claude Desktop on third-party (3P) removes four things: the chat, its copies of attached files, its outputs, and its live artifacts, which are the interactive pages that Claude created in the chat. An artifact is spared if it is still in use (version 20.10192.0 or later) or if several chats changed it (version 20.3155.0 or later). Live artifacts that belonged to chats deleted before Claude Desktop 4.16336.0 stay on the device.